**Package launchers in Claude plugin directory validation**

A package launcher, in Claude plugin directory validation, is a command that downloads a package and runs it. `npx`, `bunx`, `pnpm dlx`, `yarn dlx`, `uvx`, `pipx run`, and `uv run` all count. Every package that a launcher runs needs an exact version, never a range or `@latest`:

```bash
npx -y <package>@1.2.3
```

Python code has to start with `uv run` from a lockfile; a PyPI version such as `uvx <package>==1.2.3` isn't accepted. Breaking these rules blocks with **Can’t confirm which code runs** or **Can’t confirm which Python code runs**.